The callback that hands out assertions for short-lived gateway tokens can accept either a client certificate or a bearer token from a self-hosted Claude Managed Agents server. For the certificate, use `type: mtls` with `cert_file` and `key_file`. For the token, use `type: bearer_file` with `token_file`. Kubernetes installs keep certificate files and any client secret in a Secret named by `server.extensionFiles.secretName`, with `cert_file`, `key_file`, and `secret_file` pointing under `/run/cma-server/extension-files/`. The chosen type goes in `assertion.auth` of the `oauth_exchange` supplier.